A themes analysis and a summary of the same novel can share everything except the user message. Giving both requests to `claude-opus-5-6` an identical instruction block and an identical cached copy of Pride and Prejudice makes a best-effort cache hit more likely. The Python code below submits the pair to Claude's Message Batches API with `client.messages.batches.create`.

```python
import anthropic
from anthropic.types.message_create_params import MessageCreateParamsNonStreaming
from anthropic.types.messages.batch_create_params import Request

client = anthropic.Anthropic()

questions = {
    "my-first-request": "Analyze the major themes in Pride and Prejudice.",
    "my-second-request": "Write a summary of Pride and Prejudice.",
}

message_batch = client.messages.batches.create(
    requests=[
        Request(
            custom_id=custom_id,
            params=MessageCreateParamsNonStreaming(
                model="claude-opus-5-6",
                max_tokens=1024,
                system=[
                    {
                        "type": "text",
                        "text": "You are an AI assistant tasked with analyzing literary works. Your goal is to provide insightful commentary on themes, characters, and writing style.\n",
                    },
                    {
                        "type": "text",
                        "text": "<the entire contents of Pride and Prejudice>",
                        "cache_control": {"type": "ephemeral"},
                    },
                ],
                messages=[{"role": "user", "content": question}],
            ),
        )
        for custom_id, question in questions.items()
    ]
)
```